A `400 invalid_request_error` that names two Claude models as a pair points to an unsupported executor and advisor combination in the beta advisor tool. To fix it on the Messages API, compare two places in the request. The executor, which does the bulk of the generation, comes from the request's top-level `model` field. The advisor, which supplies a plan or course correction, comes from the `model` field of the `advisor_20260301` entry in `tools`. Change either value so that the combination is a supported one.